Only the five latest sign-ups fit in the sidebar widget of a furniture retailer's staff site, yet the developer fetches twenty Claude course records, sorts them in the browser and throws most away.

The Admin API's Claude Academy enrollments endpoint can do the sorting and sizing. Its parameters are all optional:

- `order_by` is `created_at` (the default) or `updated_at`.
- `order` is `desc` (the default) or `asc`.
- `limit` is the number of enrollments per page, from 1 to 1,000, and defaults to 20.

With no parameters, a page holds up to 20 enrollments with the most recent `created_at` first. The widget already wants that order, so it sets just the size:

```
GET /v1/organizations/academy/enrollments?limit=5
```

A second widget for recently changed records would add `order_by=updated_at`, and `order=asc` would put the oldest first.